A security reviewer is asked to sign off on a background service that authenticates to a Model Context Protocol (MCP) server with no user involved. She opens SEP-1046 expecting a threat checklist written for this flow and finds a single sentence on the subject.

For the security implications of the OAuth client credentials flow, the MCP proposal SEP-1046 (created 2025-07-23) refers to the existing OAuth security guidance. Her review should therefore draw on that OAuth guidance, applied to whichever of the proposal's two options the service uses: JWT Assertions as per RFC 7523 (RECOMMENDED) or client secrets via HTTP Basic authentication. She should also read the current MCP specification and its changelog for authoritative requirements, since SEP-1046 is preserved at Final status as a historical record and does not reflect later changes.